# Q&A: Project tags in the Claude API's beta organization endpoints

**How do I read the tags on a project through the Claude API? I just need the endpoint.**

Use Get Project Tags, one of the Claude API's beta organization endpoints. It retrieves a project's tags, and you call it with a GET request:

```
GET /v1/organizations/apps/projects/{claude_project_id}/tags
```

The part in braces, `claude_project_id`, is a placeholder in the path. Replace it with the ID of the project whose tags you want to see. The same path also accepts POST, but that method belongs to Update Project Tags, which changes tags. For reading them, GET is the method to send.

**I'm writing a script that changes one tag on a project, and I've been assuming that an update overwrites the whole set. So I have to send all the existing tags back along with my change, or I'll lose them. Is that right?**

No, the update merges. Update Project Tags, in the Claude API's beta organization endpoints, sets or removes a project's tags and folds those changes into the tags the project already has. Any key you don't name in the request keeps its value. The call is a POST request:

```
POST /v1/organizations/apps/projects/{claude_project_id}/tags
```

If a project has three tags and your request names only one of the keys, the values for the other two are kept. Your script can therefore send just the tag it wants to change. Removing a tag goes through this same endpoint, and leaving a key out of the request does not remove it.